**Is there a definitive list of tool names to write Inference hooks rules against?**

*I'd like to enumerate them once and be done.*

The protocol won't give you that. Inference hooks (Claude Enterprise only) defines the fields in a tool call frame but not the values a given tool arrives with. A tool's `tool_name`, its `input` fields and its `tool_info` values can differ between Claude products, differ between conversations, and change over time.

So do two things on your AI security server. Decide in advance whether a call matching no rule is allowed or denied, because unfamiliar names will show up. Then log the `tool_name` and `tool_info` values you receive and review them regularly, so you can check your rules against your own traffic.